**I just saved a custom role with our new Anthropic program on it, and I'd like to be sure it worked before I tell the team. Where do I look in Claude Enterprise?**

Check two pages. The first is Organization settings > Grants, which has a section for your grant, the program that Anthropic issued to your organization. That section lists the grant's requirements. These depend on the grant and can include data retention or a member cap.

The second is Organization settings > Roles, where the role should show "Grant role." If it shows "Grant withheld" instead, or the Grants page shows "Action required," the grant isn't in effect for a role or is on hold, and you should fix the unmet requirements.